**No sign-in and no federation settings for the conversation's organization**

When you have neither a way to sign in nor federation settings for the organization that started a conversation, use one of that organization's Developer API keys to get past the 403 error in Claude Code or the Claude Agent SDK. The other two routes depend on where you run: a personal machine calls for signing in to the organization, and a server or CI job calls for its Workload Identity Federation settings. Unset other organizations' keys and tokens first. If the organization is out of reach entirely, begin a fresh conversation.